To diagnose a lost messages cache in the Claude API, compare the request with the previous one. Did images appear where there were none, or disappear? Was parallel tool use switched through `disable_parallel_tool_use`? Either change invalidates the messages cache. A third candidate always invalidates messages too, and additionally takes out the tool and system caches on models that render its configuration ahead of them. That one is a change to the thinking parameters.